**Retention policy for Skills and MCP connections on the Claude API**

*What governs the data when I add `skills` or `mcp_servers` to a request? And do tunnels differ?*

Standard retention policy governs the first two. Agent Skills data, whether handled through `/v1/skills` or through `skills` in `/v1/messages`, is retained according to standard policy, as is data from the MCP connector (`mcp_servers` in `/v1/messages`). Neither feature is eligible for zero data retention (Legacy ZDR or the beta Enterprise Frontier Safeguards ZDR) or for HIPAA readiness.

MCP tunnels (`/v1/tunnels`), a research preview, has the same two "No" ratings. Don't expect the API to block any of the three; their data falls outside a ZDR arrangement, and they shouldn't carry protected health information when HIPAA readiness is enabled.